Global appreciation is the EU approach to likelihood of confusion under Art. 8(1)(b) EUTMR, as described by the `/ip-legal:clearance` skill in Anthropic's claude-for-legal repository. All relevant factors are assessed holistically through the eyes of the average consumer. The skill lists four key differences from US multi-factor tests: phonetic similarity gets greater weight, translation equivalents (the mark translated into EU languages) are standard, "likelihood of association" is recognized beyond source confusion, and the distinctiveness of the earlier mark carries more weight.